One property of one model needs to change for a municipal transit agency's rider-information agent. The developer, working on a self-hosted Claude Managed Agents server, assumes this means copying out the model's whole definition, and searches in vain for an environment variable to hold it.

The server has a built-in model catalog, and `models.settings` holds changes to it, keyed by model ID. The setting is file only: it has no environment variable and no default. It goes in `compose.config.yaml` on Docker Compose, or in the chart's `server.config` value on Kubernetes.

Each entry either changes a catalog model or adds a new one. For a model already in the catalog, any field left out keeps its built-in value, so one line is enough:

```yaml
models:
  settings:
    <catalog-model-id>:
      forced_tool_choice_supported: false
```

The servers need a restart after the file is edited.